# Worked Example: Mapping a Team's Tools to the Data Analyst Plugin

Suppose an analytics team writes notebooks in Jupyter, measures product usage in Amplitude and tracks its projects in Linear. It installs the Data Analyst plugin from Anthropic's knowledge-work-plugins repository:

```
claude plugin marketplace add anthropics/knowledge-work-plugins
claude plugin install data@knowledge-work-plugins
```

The team wants to know whether its tools fit. According to the plugin's `CONNECTORS.md`, plugins are tool-agnostic, meaning that workflows are written around categories of tool instead of named products. The `.mcp.json` file pre-configures certain MCP servers, the servers through which tools are connected, yet any MCP server belonging to the category works. The team therefore checks each tool against its category.

**Step 1: notebooks.** Jupyter belongs to the category written `~~notebook`. The server included there is Hex, which the team does not use. Jupyter appears among the other options, alongside Deepnote and Observable, so the team would connect an MCP server for Jupyter.

**Step 2: product analytics.** Amplitude falls under `~~product analytics`, and it is the included server for that category. Had the team been using Mixpanel or Heap, it would have found them listed as other options.

**Step 3: project tracking.** Linear falls under `~~project tracker`. The included server is Atlassian (Jira/Confluence), while Linear and Asana are the other options. As with notebooks, the team would connect an MCP server for its own tool.

**Result.** One of the three tools, Amplitude, matches an included server. Jupyter and Linear are other options in their categories. In the plugin's files, `~~notebook` would then stand for Jupyter, `~~product analytics` for Amplitude and `~~project tracker` for Linear.